Hana writes the front end for an events agency's portal. When a Zoom-related request is refused, she needs to know why, so the page can show a useful message. The backend follows the example `requireScopes` Express.js middleware from the Authorization Patterns reference in the Zoom plugin for Claude, which checks that a token has the scopes (named permissions) a route needs.

That example refuses requests in three ways. With no access token, it returns 401 with error `unauthorized`. When the token lookup fails with a 401, meaning the token is invalid or expired, it returns 401 with error `invalid_token`. When scopes are missing, it returns 403:

```javascript
return res.status(403).json({
  error: 'insufficient_scope',
  message: 'Token missing required scopes',
  required_scopes: requiredScopes,
  missing_scopes: missingScopes,
  your_scopes: tokenScopes
});
```

Any other error is passed to `next(error)`. Hana can branch on the `error` field and display `missing_scopes`.